For every wedding it books, a catering business spins up a Slack channel and wants each new question from staff handled by Claude in its own side conversation from the first minute. The automation adds Claude and requests that behavior in one call, and the call comes back refused.

The behavior is the `thread` reply mode of the Claude Tag API, a beta limited to Claude Enterprise organizations. It starts a session in a thread under each new top-level message from a workspace member, with some messages excepted. However, `thread` is never available in a channel where Claude hasn't been used, and a Set Up Slack Channel request doesn't get around that. The `400` carries `slack_channel_set_up_settings_refused`.

The automation should leave `thread` out of setup and send it with Update Slack Channel once Claude has been used there, provided the organization has the mode:

```json
{"settings": {"reply_mode": {"type": "thread"}}}
```